**The fetcher was updated, yet the lead still uses the old version**

A team trims the tools of a fetcher agent on Claude Managed Agents (beta) and finds that the lead agent and a deployment continue with the earlier configuration. Both reference a specific version, and updating the fetcher leaves those references where they were. The deployment is fixed by pointing it at the new agent version. The lead is fixed by updating the lead itself. Look for such references in every deployment and in each `predefined_agents` list of `subagents` or `workflows` (`predefinedAgents` for Java and PHP, `PredefinedAgents` for C# and Go).